A language tutoring chat has a tidy-up habit. Before each new request, it goes back through the conversation, fixes the student's earlier typos, and shortens long tutor replies. It also resends the model's earlier responses in full, reasoning included. After the switch to Claude Opus 5.6, some follow-up messages come back as 400 errors.

The rewriting is the thing to check. Claude Opus 5.6 (`claude-opus-5-6`) always has thinking on, and its responses can include `thinking` blocks alongside the text. When a Messages API request sends those thinking blocks back, the earlier turns of the conversation must be kept unchanged. A request that breaks this rule can return a 400 error.

The tutor should send earlier turns as they were and add the student's new message after them. This check matters even for teams coming from Claude Opus 5.5, whose thinking and tool choice settings otherwise carry over.